**I assumed Claude Fable 5.2 hands off to another model by itself when it refuses. Mine just stops. Bug?**

That is the expected behavior. Server-side refusal fallbacks for Claude Fable 5.2 (`claude-fable-5-2`) are opt-in, so a request without the `fallbacks` parameter simply ends when it is refused. The recommendation is to include the parameter by default in code for this model.

Once it is set, a policy decline makes the Claude API re-run the same request on your fallback model within the same call, with no second request from you. It needs a beta such as `server-side-fallback-2026-07-01`. The Batches API rejects the parameter, and it is unavailable on Amazon Bedrock, Vertex AI and Microsoft Foundry.